The VideoDB connector for Claude is set up by first connecting a VideoDB account. After that, its listing says, the user shares a public video link or asks, "What's in my VideoDB library?" One condition applies to local material: files on the user's computer must be uploaded at console.videodb.io first.